**Claude Opus 5.6 is the default advisor, so it works under any agent model, correct? We're upgrading to Claude Mythos 5.2 next sprint.**

Not for that upgrade. In Claude Managed Agents (beta), an agent on Claude Mythos 5.2 or Claude Fable 5.2 accepts only two advisor models: `claude-fable-5-2` and `claude-mythos-5-2`. `claude-opus-5-6` is not one of them, and an invalid pairing gets a 400 when the agent is saved. So when you move the agent, also change the advisor's `model` in the `multiagent` block:

```json
"advisor": {"type": "enabled", "model": "claude-mythos-5-2"}
```

`claude-fable-5-2` is equally acceptable in that field. Agents on either model pair only with redacted advisors, meaning the agent reads the advice while your client cannot.